A screenwriting assistant shows a short notice and closes the stream the moment a request is declined. Its Python developer wonders whether the declined scene is now stuck in the history, and whether closing the stream early makes things worse.

Neither is a problem with the SDK thread helper for message threads (beta, header `message-threads-2026-08-12`), which keep a conversation on the server between Messages API requests. The code receives the `stop_reason: "refusal"` response as usual, but the helper doesn't keep that turn. It takes back the messages given to that call, and the next turn starts a new thread with the conversation from before the refused turn. This matters because the API might already hold the refused turn, and a continue request can't remove it.

If the app stops reading a stream after it shows `stop_reason: "refusal"`, the helper still treats that turn as a refusal.